On his first week in a payer's correspondence team, a new associate is asked to design the letter that confirms a service has been authorized. He would like to see a finished example before starting from a blank page.

The Prior Authorization Review skill, a Claude Code skill in the anthropics/healthcare repository, provides a sample approval letter format. The file is `Medicare_PA_Approval_Letter.pdf`, and it is located in `prior-auth-review-skill/assets/`:

```
prior-auth-review-skill/assets/Medicare_PA_Approval_Letter.pdf
```

He opens it to see the format, then writes his own custom template in a text-based format such as `.txt` or `.md`. In it he uses placeholders, bracketed names like `[AUTH_NUMBER]` that the skill replaces automatically. He saves the result as `medicare_approval_letter.txt`, a name that contains the "approval" keyword the skill looks for.